After fifteen years in Vim, Marcus keeps typing `hjkl` into the Claude Code prompt by reflex and then backspacing over the letters. For longer requests he drafts in his editor and copies the text across.

Claude Code includes a Vim-style editing mode for the prompt input, which lets him edit in place. There are two ways to enable it. He can run `/config` and change Editor mode, or he can set `editorMode` to `"vim"` in `~/.claude/settings.json`:

```json
{
  "editorMode": "vim"
}
```

If he later shares the machine with someone who finds modal editing confusing, setting Editor mode back to `normal` turns it off. The mode covers a subset of NORMAL- and VISUAL-mode motions and operators, and Enter in INSERT mode still submits the prompt, which differs from standard Vim.